**I assume my parser for Compliance API local session transcripts needs separate branches for MCP blocks and server tool blocks. What are their type names?**

Separate branches aren't needed. When the Compliance API (Claude Enterprise) returns the transcript of a local session, meaning one that ran on a user's machine, it normalizes MCP tool calls and their results into ordinary `tool_use` and `tool_result` blocks. Most server tool calls and results get the same treatment.

Your parser therefore deals with `text`, `tool_use` and `tool_result`. A block of any other type is replaced by a placeholder of the form `[<block type> content not shown]`; an image, for instance, comes back as a `text` block reading `[image content not shown]` with `truncated` set to `true`.